Beatriz locked Claude Code to administrator-approved tool servers, but a session started by an internal app connects to a server she never approved. She had enabled the lock without writing a list.

`allowManagedMcpServersOnly` doesn't block an `allowedMcpServers` list that arrives in parent settings, the settings a host app passes at launch once `parentSettingsBehavior: "merge"` is deployed. The lock enforces whichever list wins as the managed value. When no admin source supplies one, the parent's list is honored.

Beatriz sets her list in the highest-priority admin source, next to the lock:

```json
{
  "allowManagedMcpServersOnly": true,
  "allowedMcpServers": [{ "serverUrl": "https://mcp.internal.example.com/*" }]
}
```

A list there blocks the parent's and is the one Claude Code enforces. Older versions behaved differently: before Claude Code v2.1.223, a value for either key in any admin source blocked the parent's list.